The portfolio-rebalance-review skill in Anthropic's Claude for Financial Advisors plugin tells Claude to name each closing follow-up plainly and run only those the advisor accepts. Each accepted item has a fixed place in the review file. A further read, such as thematic and factor exposure, is folded into the Further reads section and framed as the analytics platform's own finding. An alternative approach goes beside the plan it is an alternative to. The current-against-proposed comparison folds in where Step 4b says, which is the drift analysis's Before / After section.